**Google Cloud, Anthropic managed: what URL and auth for token usage analytics?**

Use the `claude.googleapis.com` host with your project in the path, and a Bearer token from `gcloud`. For the beta Get Token Usage By Dimension endpoint, the call is:

```bash
curl -G https://claude.googleapis.com/v1/projects/$ANTHROPIC_GOOGLE_CLOUD_PROJECT/locations/global/claudeOrganization/invoke/v1/organizations/analytics/usage \
    -H 'anthropic-version: 2026-10-21' \
    -H 'anthropic-beta: analytics-usage-cost-2026-08-24' \
    -H "Authorization: Bearer $(gcloud auth application-default print-access-token)" \
    -d 'starting_at=2026-09-01T00:00:00Z'
```

The usual path, `/v1/organizations/analytics/usage`, comes after a prefix made of the project, the `global` location and `claudeOrganization/invoke`. The `Authorization` header holds the output of `gcloud auth application-default print-access-token` where the Claude API example places an Anthropic API key. The version and beta headers match those used on the Claude API.